**Scope changes replace the connection instead of editing it (Claude Platform Linked billing, beta)**

A scope change happens when a linked customer approves scopes that differ from those on their connection, such as `offline_access` on top of `billing:attribution`. In Linked billing (beta), where the connection links the customer's Claude organization to your user profile, the code exchange doesn't update the connection in place. It ends the earlier one together with its OAuth tokens, then creates another under a new ID. Save the new connection ID and the new OAuth tokens, both of them.